A developer at a small bicycle repair chain has been asked to text customers when their bikes are ready. The shop has chosen Twilio, but she has never worked with it and does not know which of its APIs to start with.

The Twilio plugin, listed on the Claude marketplace at claude.com/marketplace/plugins/twilio, is aimed at this question. Its listing sums it up as "Find the right Twilio API for SMS, voice AI agents, email and OTP," where OTP means a one-time password. The plugin brings Twilio's docs and API specs inside Claude and Claude Code, so that SMS, voice, email and AI agent features can be built there.

She opens the listing, selects "Add to Claude," and asks how to send an SMS with Twilio. Claude finds the right API, its parameters and code samples for her.